**Limits of a held ask in sec-default**

Claude Code's sec-default mod can hold an ask, meaning a permission verdict that requires an answer, so that a person's plugin cannot loosen it on `tool.check`. A held ask is still an ask. Whatever answers asks for the person answers this one too, including a classic `PermissionRequest` hook of theirs. The control for those hooks is `allowManagedHooksOnly`. The hold also has no reach in a session where sec-default is not seated.